Priya maintains inventory software in C# and wants to try a small server that lets Claude for Desktop look up weather alerts and forecasts. Her laptop was set up years ago, and she can't remember which toolchain version is on it.

The Model Context Protocol (MCP) "Build an MCP server" quickstart fits her goal. MCP servers expose tools, which are functions an LLM can call with user approval, and the quickstart builds a weather server with two of them. Its C# version requires the .NET 10 SDK or higher. Priya checks what she has:

```bash
dotnet --version
```

If `dotnet` is missing or the version is below 10, she downloads it from the official Microsoft .NET website at https://dotnet.microsoft.com/download/ and runs the same command again to verify the installation.